**Solicited and Unsolicited Adverse Events Compared**

FDA-Clinical-Protocol-Template.md is a template for Phase 2 and 3 trials conducted under an Investigational New Drug (IND) or Investigational Device Exemption (IDE) application. It is an asset of the clinical-trial-protocol skill in Anthropic's anthropics/healthcare repository, and it distinguishes two ways an adverse event (AE) surfaces.

| | Solicited AE | Unsolicited AE |
|---|---|---|
| How it arises | The participant is specifically asked about it | Without any prompting, or after a general question |
| Template's sample question | "Have you noticed any dry mouth since you started the study medication?" | "Have you noticed anything different since you started the study; began the study intervention, etc." |
| What the protocol describes | Which AEs are collected this way | How such events are captured |

The reporting and data collection system should be planned to avoid double capture, in which one event is logged under both headings. The protocol also gives a time period of collection, such as Days 0-28, and notes how long serious adverse events (SAEs) are collected, usually the whole study.

A separate classification is expectedness. Expected adverse reactions, those known to occur for the study intervention, should be collected in a standard, systematic format with a grading scale based on functional assessment or magnitude of reaction.

The template's customizable example text captures all AEs that do not meet SAE criteria, local and systemic reactions included, on the appropriate case report form. Recorded items are the description, onset time, clinician-assessed severity, resolution or stabilization time, and relationship to study product, which only those trained and authorized to diagnose may assess. All on-study AEs are documented whatever their relationship and followed to adequate resolution.